Subscribing to Claude's offer in the Azure Marketplace happens inside the Microsoft Foundry deployment flow. On your first Claude deployment, the portal adds a step in which you read the Marketplace terms and choose an industry. Confirming that step accepts the terms and starts the subscription, and the control that confirms it is labeled **Agree and Proceed**.